A shared script for a ski-resort snow-report generator refers to a profile called `reports`. It runs on Nadia's machine and fails on Tom's, although neither of them ever created that profile. The script sets `ANTHROPIC_PROFILE=reports`, and only Nadia has a Claude key exported.

In the latest version of the `ant` CLI, when no key or token is piped to the command, the outcome for a nonexistent profile depends on how it is named:

- Named by `--profile`, it makes API requests fail.
- Named by `ANTHROPIC_PROFILE`, it makes them fail unless `ANTHROPIC_API_KEY` or `ANTHROPIC_AUTH_TOKEN` is set. Nadia's key explains her success.

Tom can create the profile by signing in:

```bash
ant auth login --profile reports
```

If he signs out of it later, requests that pass it with `--profile` fail unless the profile holds federation settings.